**`user.account_uuid` and `user.account_id`**

`user.account_uuid` is a standard attribute on Claude Code's OpenTelemetry metrics and events that holds the account UUID. `user.account_id` holds the account ID in the tagged format that matches Anthropic admin APIs, such as `user_01BWBeN28...`. Claude Code includes the two attributes when the user is authenticated. A single environment variable, `OTEL_METRICS_INCLUDE_ACCOUNT_UUID`, controls both, and it defaults to true.